A technical lead at a health-data startup reviews every add-on before her team turns it on in Claude. Her first question about any of them is simple: what actions does it expose, and how many are there?

For the Arca FDA, Trials & PubMed plugin (also called Arca Life Sciences), the Claude marketplace listing names four tools:

```
fetch_source_record
list_datasets
search_medical
search_papers
```

Two of them, `search_medical` and `search_papers`, are searches by name; the other two are `list_datasets` and `fetch_source_record`. The listing describes the plugin as a whole as a read-only search of public records that Arca mirrors, with citations to original sources, and says it cannot file reports or submissions. That gives the lead a short, complete inventory to record in her review.